A cautious tech lead, Farah, has several Claude sessions implementing features in parallel. She considers making them pause and ask her for a yes while they write code.

In Claude Code this would be a hook, a command that runs on matching actions, and the question is where such a hook belongs. Claude Academy's AI-native SDLC playbook places a hook that asks a human for approval with the gates in Stage 5: Deploy, and keeps it out of the build phase. An approval prompt during the build puts a person back on the critical path of all the sessions running in parallel.

During the build, Farah can use hooks for other jobs: blocking edits to protected paths such as generated classes, running the formatter and linter after edits, and keeping credentials out of the diff. Her sign-off goes with the deploy gates.